**Tracing a Claude charge back to its offering**

A finance reviewer who sees Claude usage on a cloud bill can work backward from the billing channel. Charges that come through the Azure Marketplace fit Microsoft Foundry, the offering with Azure-native endpoints. Charges that arrive through Google Cloud fit Claude Models on Google Cloud. AWS Marketplace is the channel used by the Anthropic-operated offering named Claude Platform on AWS.